**Measuring how many of a day's artifacts were published**

Publication is tracked as a subset of creation in the Claude API's artifact analytics, so the published figure for a bucket can equal the created figure in `artifacts_created_count` but cannot be larger. An artifact from Claude Code or Cowork enters the published figure when anyone with the link can open it. Get Artifact Activity (`/v1/organizations/analytics/artifacts`) reports this figure on each row as `published_artifacts_created_count`.